**Claude for nonprofits: implementation timeline**

The Claude for nonprofits admin guide sets no schedule for its four rollout phases (Foundation, Activation, Acceleration and Expansion). It says directly that there is no "right" timeline for implementation. One organization may move quickly toward organization-wide adoption of Claude, while another takes a measured, department-specific approach, and both paths are supported.